To keep UI updates thread-safe when Zoom Video SDK frames arrive in a Linux Qt app, the update should run on Qt's main thread by way of its event system. The Zoom plugin's SDK Wrappers and GUI Integration guide handles this inside the frame callback `onRawDataFrameReceived`. Once the frame is a `QImage` called `frame`, the callback queues the work for `m_videoWidget`, a `QtVideoWidget*`:

```cpp
QMetaObject::invokeMethod(m_videoWidget, [this, frame]() { m_videoWidget->updateFrame(frame); }, Qt::QueuedConnection);
```

The mechanism in use is `QMetaObject::invokeMethod`, given `Qt::QueuedConnection` as its final argument.